`agent-memory-2026-07-22` was the beta header sent on all Claude Managed Agents memory store calls, in place of `managed-agents-2026-04-01`, by these Claude SDK releases as of July 2, 2026: C# 12.35.0, CLI 1.16.0, Go 1.56.0, Java 2.48.0, PHP 0.36.0, Python 0.116.0, Ruby 1.55.0, and TypeScript 0.110.0. Code that passed `betas` explicitly on memory store calls had to replace the old value with the new one and not list the two together.